Mei-Ling's MCP client copies only mandatory tool arguments into HTTP headers, on the assumption that optional ones can stay in the body. Calls to a storage tool start failing whenever a user picks a region.

On the Model Context Protocol's Streamable HTTP transport, being optional does not exempt a parameter. SEP-2243 (created 2026-02-04, Final) lets a tool schema mark a parameter with `x-mcp-header` so that its value is mirrored into an `Mcp-Param-` header. If an optional marked parameter is provided in the arguments, the client MUST include the header. With `"x-mcp-header": "Region"` and `"region": "us-west1"`, her client sends:

```http
Mcp-Param-Region: us-west1
```

The header is left out when the parameter is null or absent from the arguments. Since the SEP is kept as a historical record, she should check the current MCP specification for up-to-date wording.